**Register the bucket** and **Create and validate your key** are two Admin API steps for customer-owned storage that a company handles in a specific way when connecting its own bucket to offer Enterprise Frontier Safeguards (EFS) on Claude Platform. For the first, it sends no user profile ID. The second applies only if the company uses a customer-managed key, and in that case it creates and validates the key and then stops before the attach step.